**Q: As a PI, I figure the only real trap in balancing bench work and strategy is students who never look up from troubleshooting. Does the bio-research plugin's decision-tree guidance agree?**

That trap is only one of three. The Decision Tree Navigation skill in Anthropic's bio-research plugin calls hands-on execution Level 1 and strategic evaluation Level 2, and it lists these common failure modes:

1. **Stuck in Level 1:** troubleshooting endlessly without reassessing the plan, which is the case you describe.
2. **Only Level 2:** a brilliant strategist who never rolls up their sleeves.
3. **No rhythm:** switching between levels randomly instead of deliberately.

A student who only strategizes, or who jumps between modes at random, also fits the skill's list of failures.